**Q: The Catalyst by Zoho page in the Claude marketplace seems to call itself a Codex plugin. Am I reading that correctly, and what is it supposed to do for a developer?**

You are reading it correctly. The Catalyst by Zoho listing in the Claude marketplace refers to the plugin as "the Codex plugin," on the same page that offers an "Add to Claude" button. As for its purpose, the listing says that it "helps developers use Catalyst services directly from their coding workflow." Catalyst by Zoho is the platform behind those services, and the listing describes it as a full-stack development platform for building web applications, APIs, automation workflows, and AI-powered software.